**Writing site names for a restricted web search**

To name a site that Claude's web search may draw results from, write just the domain: `ontario.ca`, with the `https://` prefix left off. One such entry reaches that domain's subdomains as well. Several sites are given as separate items of a list. In a Messages API request, this list is the value of the `allowed_domains` field inside the `web_search` tool's entry.

```json
"allowed_domains": ["ontario.ca", "cwbgroup.org"]
```